Claude Sonnet 4.6 comes with three specifications worth remembering: a context window of 1M tokens, a max output of 128K tokens and support for adaptive thinking. Adaptive is the thinking mode recommended for this model. Within the Sonnet line, Claude Sonnet 4.6 is a previous-generation release, and the current Sonnet is Claude Sonnet 5.6.